**First time doing this. The EFS storage steps list creating roles after creating the bucket, but my CloudFormation deploy already succeeded. What do I run now?**

Nothing more for the roles. With Enterprise Frontier Safeguards (EFS, in beta) customer-owned storage on Amazon S3, the CloudFormation stack from the Claude Console creates the bucket, its KMS key and all seven IAM roles that give Anthropic access, in one deploy. The Console's Terraform file works the same way: a single apply creates the roles along with the bucket and key.

Creating roles by hand is needed only if you chose **Your own tooling** in the **Connect storage** dialog. In your case, go back to that dialog and click **Test setup**.